`/v1/agents`, `/v1/sessions`, and `/v1/environments` are the endpoints covered by the data handling status of Claude Managed Agents self-hosted sandboxes (beta). For these endpoints the feature is not eligible for HIPAA. It is also not eligible for zero data retention (ZDR), apart from self-hosted Managed Agents under Legacy ZDR.